Keeping an AI reviewer's findings accurate and getting review rounds to converge are the goals Anthropic gave for tuning AI code review. The files named for that tuning are CLAUDE.md and REVIEW.md. Attendees were told they would learn how to do it in a session Anthropic scheduled for November 18, 2026, called "How the Claude Code team does code review."